**Q: What table-level metadata does the data-context-extractor skill's domain template ask for?**

Under Key Tables, the domain template in Anthropic's Data Analyst plugin gives each table five fields. Location is written as `project.dataset.table` or `schema.table`. Description says what the table contains and when to use it. Primary Key names the column or columns. Update Frequency is daily, hourly or real-time, together with the lag. Partitioned By names the partition column, if applicable.

```markdown
### [TABLE_1_NAME]
**Location**: `[project.dataset.table]` or `[schema.table]`
**Description**: [What this table contains, when to use it]
**Primary Key**: [COLUMN(S)]
**Update Frequency**: [Daily/Hourly/Real-time] ([LAG] lag)
**Partitioned By**: [PARTITION_COLUMN] (if applicable)
```